# Design note: planning around security scans when releasing a Claude plugin

**Context.** Our team maintains an internal plugin in a Claude Team organization. We test it with a few colleagues through **Share**, which gives a plugin to named members, and then release it with **Publish to org**, which puts it in the organization's library. Our organization runs a security scan on plugins, including what members publish.

**Scan and sharing.** A plugin that hasn't passed the scan can't be shared. This holds while the scan is running, after the scan blocks the plugin, and when the scan can't finish. In those states **Share** is either missing or only copies a link, so the maintainer should look at the scan before reporting a fault.

**Scan and publishing.** On a Team plan, the **Publishing** setting is **Open** unless an Owner has changed it, and ours hasn't. Under **Open**, no one reviews the plugin before it's published. Because our organization scans what members publish, the plugin goes live only after the scan passes. We therefore announce a release once the plugin's page shows it as published, and not at the moment of selecting **Publish to org**.

**Updates.** Editing the plugin doesn't update the library copy. After a version is published, further edits reach the organization only when the creator publishes again. Our release checklist ends with that step for every change we want all members to receive.